**Telling Claude which functions it can call**

A developer who wants Claude to call a function, such as one that returns the current date and time, has to describe that function in the API request. The description is written as a JSON schema. The schemas for the available functions go into a list, and that list is passed to the Messages API call `client.messages.create()` as the `tools` parameter. A Python request to Claude on Google Cloud's Vertex AI needs this argument for tool use to be enabled:

```python
response = client.messages.create(
    model=model,
    max_tokens=1000,
    messages=messages,
    tools=[get_current_datetime_schema],  # list of JSON schemas
)
```